An owner reviewing a month of posts needs to see which ones require a new Canva design, which reuse an earlier design and which are plain text. A Path column carries that distinction in the calendar that Anthropic's small-business plugin shows for the sample HVAC company Okonkwo Mechanical. Beside it sit Date, Channel, Theme, Asset type and Angle, with every row tagged Useful, Offer, Proof or People. The calendar belongs to the worked example of the social-content-engine skill.